**One of my engineers needs more capacity on our Claude Team plan. I assume I buy her a new Premium seat and then get rid of her old one?**

A purchase usually isn't needed, because going from Standard to Premium (the seat type with higher usage limits) counts as a reassignment. Open Organization settings > Members, find her, click the dropdown under Tier and pick "Premium." Buying only comes into it when your Premium allocation is full: if all your Premium seats are assigned, you'll be prompted at that point to purchase another. On cost, a Standard-to-Premium upgrade is prorated to your billing cycle, and the price difference is charged right away. The dropdown shows Premium only if your plan already owns at least one Premium seat.